**I'm new to email design. Can I get separate pieces, like a header or a button, rather than a whole email?**

Yes, with the `email-template-blocks` skill in the Email Template Design – Automations.app plugin from the Claude marketplace. According to the listing, the skill designs portable HTML email template blocks and reusable modules. A block or module is a single piece of an email that can be used in more than one template. The listing names six kinds: headers, heroes (the large lead area near the top of a message), buttons, feature rows, dividers and footer variants. Both pieces you mention, the header and the button, are on that list.